**Q: Where's the setting for who can use Claude in Slack? Can't find it.**

For Claude Tag, it's on the **Advanced** tab of the **Slack** page, and an Owner is the person who changes it. The path runs like this:

1. Under **Claude's access**, go to the **Channels** tab.
2. Select the **Slack** row, which opens the **Slack** page.
3. Switch to the **Advanced** tab.

The restriction you use there depends on your plan. It's **Restrict to your organization** on Team plans (effective outside Slack Connect channels) and **Restrict to roles with Claude Tag access** on Enterprise plans. Until an Owner sets one, anyone in the connected Slack workspace can invoke Claude in channels, with or without a Claude account.